Signing in to AWS takes Anders a while. `aws-vault` opens a browser for SSO, he hunts for his phone, and he approves the MFA prompt. By then Claude Code on Amazon Bedrock has often given up with `AWS default-chain credential resolve timed out`.

The cause is a 60-second limit on the AWS credential chain resolve that fills Claude Code's credential cache. His sign-in isn't stuck; it simply needs more time. `CLAUDE_CODE_AWS_CHAIN_RESOLVE_TIMEOUT_MS` raises the limit for this kind of interactive sign-in. The value is in milliseconds, so three minutes is written as 180000:

```bash
export CLAUDE_CODE_AWS_CHAIN_RESOLVE_TIMEOUT_MS=180000
```

The higher limit is meant for sign-ins that legitimately run long. A `credential_process` helper waiting for input it can't receive is a stall, which produces the same error.